Someone building an agent with skills on Claude Platform may go looking for the beta header that unlocks skill endpoints. There is nothing to add, because the Skills API has left beta and its requests work with no beta header at all. Older code may still send `skills-2025-10-02`; such calls continue to succeed, with responses returned in the shapes used during the beta.